**Can I skip auditing committers if I turn repository skills off?** My plan for self-hosted Claude Managed Agents was to set `git.repository_skills` to `false` and attach whatever repos people ask for.

The audit is still needed, because that setting does less than your plan assumes. With `git.repository_skills` set to `false`, your server stops pointing agents to a repository's skills, and that is its only effect. The skills in the `.claude/skills` directory remain readable, and agents can always read them. Those skills are a channel for instructions: anyone able to commit to the repository can direct the agent through them. Check who can commit to each repository before you attach it to a session, whatever value the setting has.